The security-minded developer at a concert-lighting software shop is drafting a timeline: once someone falls outside the approved networks, how soon does all of their Claude activity end? She expects one answer and needs two.

Under a Claude Enterprise IP allowlist (beta), which blocks access to covered apps from unlisted IP ranges, work already in motion lasts for different periods. If Claude is working on a task in a chat when the user is blocked, that task can continue for up to 24 hours. Cloud scheduled tasks have no time limit: those in Cowork, in the unified Claude experience, and in Claude Code keep starting runs on schedule or on GitHub events.

The blocked user loses the controls in both cases. From outside the list, they can't open or control that chat, and they can't open or change those scheduled tasks in the Claude apps.